**Keeping people distinguishable when they share a customer's linked profile**

Everyone at one customer sends the same profile ID on requests that the customer pays for, so that ID alone can't tell Anthropic which colleague a request came from. Claude Platform's Linked billing beta closes the gap with a second value: an opaque identifier for the person, sent next to the customer's profile ID. Never use the person's phone number, email address, or name for it. The field in the Claude API request that takes this identifier is `metadata.user_id`:

```json
{
  "metadata": {"user_id": "u-90f2ab"}
}
```